**My project notes are a mess, half typed into a file and half still in my head. Can the MindMeister plugin for Claude turn that into something visual?**

It can handle both halves, once the assistant has been authorized to use your MindMeister workspace. For ideas that aren't written down yet, the MindMeister MCP server lets the assistant build a mind map from a prompt: you give it a topic, an outline or a brain dump, and it produces a structured visual map. For material that already exists, the assistant can convert documents and notes into maps. You upload a file or paste an outline, and MindMeister says you get "a clean, organized structure" back as a map.